**`tool_choice`: executors that refuse forcing**

A forced `tool_choice`, which requires the model to call a tool, is rejected by eight models when they act as executor (the request's top-level `model`) with the Claude API's beta advisor tool: `claude-opus-5-6`, `claude-sonnet-5-6`, `claude-opus-5-5`, `claude-sonnet-5-5`, `claude-fable-5-1`, `claude-mythos-5-1`, `claude-fable-5-2` and `claude-mythos-5-2`. On these models a call to the advisor, the model that supplies strategic guidance, cannot be forced. The prompt is the place to encourage it.